A director of research opens a workbook meant to support a new stock report and counts the worksheets along the bottom. He wants to know whether anything is missing before he passes it on for valuation.

The initiating-coverage skill in Anthropic's GitHub repository anthropics/financial-services defines completeness for its Task 2 (Financial Modeling). The Excel financial model must have all 6 essential tabs:

1. Revenue Model
2. Income Statement
3. Cash Flow Statement
4. Balance Sheet
5. Scenarios
6. DCF Inputs, which prepares the inputs for valuation in Task 3

Having the tabs is only part of the standard. The cash flow statement and the balance sheet must be full, with all line items. The three scenarios must also be complete: Bull (optimistic but achievable), Base (most likely) and Bear (downside risks and triggers). A workbook with five tabs, or with an unfinished Bear case, is incomplete by this measure.